**Does the clinical-trial-protocol skill have the monitor write one report at the end of the study? That's what I was told.**

That is mistaken. In the monitoring guidance of the clinical-trial-protocol skill, part of Anthropic's anthropics/life-sciences repository, the monitor prepares a monitoring visit report after each visit. The report is submitted to the sponsor. The site receives the findings and responds to any issues raised, and corrective actions are then followed up. A study that has a site initiation visit, several periodic visits and a close-out visit would produce a monitoring visit report for every one of them.